# Briefing for administrators: access and control of Claude Code artifacts

**Subject.** Artifacts are live, interactive web pages that Claude Code builds from a session's work and that their authors can share with colleagues. This briefing reflects Anthropic's announcement of June 18, 2026.

**Who could use the feature at launch.** Artifacts was released as a beta to Claude Team and Enterprise organizations. Users reached it from the Claude Code CLI and from the desktop app. The resulting pages were viewable in any browser.

**Who can see a page.** Visibility starts narrow: each artifact is private to its author by default. The author decides when to share it with teammates and the organization, and does so directly from the page. The organization is the outer limit. Viewing requires being an authenticated member of the organization, and there is no way to make an artifact public.

**What administrators control.** Anthropic names four administrative capabilities:

- an org-level toggle for managing access;
- role-based scoping, also for managing access;
- retention policies, which admins set;
- org-wide visibility, obtained through the compliance API.

**How content changes over time.** An artifact keeps one link through its updates. Every publish creates a new version at that same link, and version history allows a restore at any time. Users also have a gallery in which they can browse and manage all the artifacts they have made. The gallery covers a user's own artifacts, while the compliance API is the route Anthropic gives admins for seeing across the organization.